Anomalies is the last part of the run summary written by `/oc-status`, the skill in the litigation-legal plugin of Anthropic's claude-for-legal repository that drafts status requests to outside counsel. It holds two lists. The first names matters that have no outside counsel assigned, and any of those rated high or critical risk are flagged. The second names matters that do have outside counsel but lack an email address in the matter log.